**Loading Zoom video into a React page**

Before a React client can display a Zoom session, it needs a signed JWT, the toolkit code and a place to render. The Zoom plugin for Claude's example obtains the JWT by POSTing `sessionName`, `userName` and `role` to the backend route `/api/zoom-token`. It loads `@zoom/videosdk-zoom-ui-toolkit` with a dynamic `import()`, takes the default export and imports the toolkit CSS. The render target is a container referenced by a ref:

```typescript
return <div ref={containerRef} style={{ width: '100%', height: '100vh' }} />;
```

The fetching and importing happen in the `useEffect` of a `'use client'` component named `VideoSession`, built on the Zoom Video SDK UI Toolkit.